**Certifications as the highest-leverage field**

The grant-rfp-writer skill in Anthropic's Small Business plugin singles out one entry in its organization profile, the reusable record of the applicant: "Certifications are the highest-leverage field in the profile." It means set-aside certifications such as 8(a), HUBZone and SDVOSB. The skill gives two reasons. Certifications cut the eligible universe down to something a small organization can actually compete in, and set-aside solicitations are where the realistic wins are found.